The backend of a crossword-hint game builds its Claude API requests in Go, then converts each one to a map, edits a key and posts it by hand, all because one value must differ from the type that the struct declares.

Request structs in the Anthropic Go SDK have a method for this: `.SetExtraFields(map[string]any)`. It adds non-conforming fields to the request body, and an extra field whose key matches a struct field overwrites that field. With `p` as a request struct whose `x` the API specifies as an int, this sends a float:

```go
p.SetExtraFields(map[string]any{
	"x": 0.01,
})
```

For security reasons, `SetExtraFields` should receive only trusted data. The developer hard-codes the map and never passes in anything that players type.